**Q: What does "connection" mean in Claude Platform OAuth? A network session? A token?**

Neither. With Linked billing, the feature that lets customers pay for your product's Claude usage through their own Claude organization, a connection is the tie between one customer's Claude organization and your OAuth app (your product's registration with Anthropic).

It comes into being when the customer approves your app, and a single approval is enough. From then on it stays in place until one side ends it: the customer can, and so can you. A connection has an ID, which your back end receives together with the OAuth tokens during the code exchange. Claude Platform OAuth is in beta, so this behavior can change.